An integrations developer has stored OAuth sign-in details for an MCP (Model Context Protocol) server in a vault. Right now she checks them by starting a whole agent run and watching what happens. She would rather add a "check this login" command to her Go CLI.

The Anthropic Go SDK has a beta method for it: `client.Beta.Vaults.Credentials.MCPOAuthValidate` runs the MCP OAuth validation for one vault credential. It calls POST `/v1/vaults/{vault_id}/credentials/{credential_id}/mcp_oauth_validate`.

```go
// params is an anthropic.BetaVaultCredentialMCPOAuthValidateParams
validation, err := client.Beta.Vaults.Credentials.MCPOAuthValidate(ctx, credentialID, params)
```

The only positional ID is the `credentialID`, although the path names the vault too. What comes back is a dedicated result type, `*anthropic.BetaManagedAgentsCredentialValidation`, and not the `*anthropic.BetaManagedAgentsCredential` that `Get` and `Update` return on the same service.